**Q: If I remove a custom Agent Skill through the Claude API, do its old versions stick around so I can roll back later?**

No. An Agent Skill is a folder of instructions, scripts and resources that extends Claude, and deleting a custom one through the Skills API takes every version of that Skill with it. You don't delete the Skill and keep its version history; both go in the same call. With the Anthropic Python SDK, the call needs only the Skill's ID:

```python
client = anthropic.Anthropic()

client.skills.delete(skill_id="skill_01AbCdEfGhIjKlMnOpQrStUv")
```

If what you really want is to go back to earlier behavior, leave the Skill in place and put the older version's `skver_...` ID in the `version` field of your Messages request.